**Q: I'm new to this. I wrote a little script on my laptop that I'd like Claude Code to use as a tool. Do I have to host it somewhere online first?**

You don't need hosting. Claude Code connects to tools through MCP (Model Context Protocol) servers, and one kind, the stdio server, runs as a local process on your own machine. Stdio servers are ideal for custom scripts and for tools that need direct system access, which describes your case. Once your script is written as an MCP server, you give Claude Code the command that launches it:

```bash
claude mcp add --transport stdio myserver -- python server.py --port 8080
```

Remote options such as HTTP are for servers reached at a URL.